**Finding the extensions MCP maintainers recommend**

Someone looking for the Model Context Protocol (MCP) extensions that the protocol's own maintainers develop and recommend will find them on GitHub, in the organization at https://github.com/modelcontextprotocol/. Their identifiers begin with the vendor prefix `io.modelcontextprotocol`, as in `io.modelcontextprotocol/oauth-client-credentials`. SEP-2133, the proposal created 2025-01-21, named this category official extensions. That document records the accepted design and is not updated for later changes to the protocol.